Planning, thorough exploration of options, re-reading and verification are things a frontier Claude model spends time on before replying. That time can be cut back without taking away the model's underlying judgment, reasoning or pattern recognition. In Claude Chat and Cowork, the control that makes this cut is effort, and a lower level trims those activities while the core capabilities remain.